Weeks after her laptop was moved to a new organization, market analyst Noor updated Claude Desktop and found her old Monday report job switched on again, with Cowork following her earlier standing instructions. No prompt had asked her first.

Her company runs a third-party deployment that uses `claudeAiImport.automatic3pImport`, the key that brings content to a computer's new organization. Claude Desktop v2.31226.0 (2026-10-08) changed what it did without asking. Brought-over Cowork memory and global instructions were used at once. Scheduled tasks, plugins and skills arrived on or off as they had been. Only a brought-over project's instructions waited for the user to accept them before new tasks used them.

The delay also fits: the change could reach computers that had moved under an earlier release, at their first launch on this version. For her projects, Noor must accept the instructions before new tasks use them.